**Browser use in Cowork**

Browser use in Cowork lets Claude open websites during a task. Two browsers are possible: the built-in browser, which is part of the Claude desktop app, and Claude in Chrome, which uses members' own Chrome. On Team and Enterprise plans where **Chat** and **Cowork** are separate options, an owner can enable one of them, both of them, or neither.